The designers at Amara's agency never open a terminal. They work in Claude Desktop, and Amara, the IT lead, wants them on the same Claude apps gateway that the engineers already reach from the Claude Code CLI.

Connecting Claude Desktop takes one step on the client and one on the gateway. In Claude Desktop's own managed configuration, Amara sets the `bootstrapUrl` key to `<listen.public_url>/user/bootstrap`, where `listen.public_url` is the public URL in the `listen` section of `gateway.yaml`. For a gateway whose public URL is `https://claude-gateway.internal.example.com`, the value is:

```
https://claude-gateway.internal.example.com/user/bootstrap
```

On the gateway, she opts the designers in by adding a `desktop` key to their policy. Policies are defined by identity-provider group in the `managed` section of `gateway.yaml`.